History-building code that strips blank content or rearranges an assistant turn needs to change before it runs on Claude Opus 5.6. Each `thinking` block has to be resent exactly where it first appeared, even if it contains no visible text. Some of those blocks hold the text that Claude Opus 5.6 writes between tool calls, and they follow the same requirement. Blocks of that kind are called progress updates.